**Q: Once my team has answered a survey, what can the Polly plugin in Claude do with the replies? And can it help before that, when I'm stuck on what to ask?**

According to Polly's Claude marketplace listing, the plugin helps at both ends. After people respond, it can retrieve the responses and results, summarize the feedback and identify themes in it. The listing also says it can "Turn team responses into clear insights and next steps". For the earlier stage, when you haven't settled on wording, Polly can help draft questions. That drafting help extends beyond survey questions to activities and engagement formats as well.